To test a storefront, an agent launches a development server in the background and plans to check pages against it later. The thread goes idle while the server is still up. On another run, the server is gone after a quiet stretch.

Both outcomes follow the rules for async tools in a Claude Managed Agents (beta) cloud environment, where the agent's scripts make its calls. A process that a call leaves in the background doesn't keep the thread `running`. It can outlive the call's timeout, and it can outlive an interrupt, so interrupting the agent is no guarantee that the server stopped.

The process can also stop when the sandbox gets no calls for a few minutes, even while a script is open. A test script should check that the development server still answers before using it.